`codeHostReads` is an entry in `~/.claude.json` that matters once you connect a self-hosted code server, such as your company's GitLab or Bitbucket Data Center, to Claude Code. After the connection, the pull request commands `/ship` and `/steward` send your saved password or token to that server's web API. Changing `yes` to `no` under `codeHostReads` stops them from doing so. Because of that credential exposure, connect only a server that you trust.